A weather dashboard written in Go builds JSON snapshots in memory and sends them to Claude Platform. The developer had been writing each snapshot to a temporary file first, and also noticed that uploads go out labeled as generic binary data.

In the Anthropic Go SDK, a file upload parameter of a multipart request has the type `io.Reader`, so in-memory content works without touching disk. The SDK sends whatever the reader yields as one part of the multipart form. That part's content type is `application/octet-stream` unless the reader has a `ContentType()` method, which accounts for the generic label.

A custom reader type can add `ContentType()`. More simply, the `anthropic.File()` helper takes a reader, a file name and a content type:

```go
fileMetadata, err := client.Files.Upload(context.TODO(), anthropic.FileUploadParams{
	File: anthropic.File(strings.NewReader(`{"temp": 21}`), "snapshot.json", "application/json"),
})
```